A junior programmer building a Mac tutoring app has written the code that enters a video call and the code that listens for what happens during it. He cannot decide which of the two should run first.

The Zoom plugin, a partner-built Claude plugin in Anthropic's knowledge-work-plugins repository, settles the order in its macOS Lifecycle Workflow for the Zoom Video SDK. The app initializes the SDK and its delegate/event bridge, meaning it attaches its delegates, and only then joins the session. The flowchart's stages read:

```mermaid
flowchart TD
  B[Initialize SDK] --> C[Attach delegates]
  C --> D[Join session]
```

In the numbered sequence, step two is "Initialize SDK and delegate/event bridge" and step three is "Join session with user identity." The listening code is therefore attached first, and the join carries the identity of the user who is entering.